A create-session request for a Claude Managed Agents agent on Amazon Bedrock may name no IAM role, and in that case the session can take a role set on the agent itself. That role lives in your account and has to be given when the agent is created: naming none, or an empty one, gets the create-agent request refused by Amazon Bedrock with a 400 error. In the Anthropic Terraform provider's `anthropic_beta_bedrock_agent` resource, the argument that carries it is `execution_identity`.

```terraform
execution_identity = {
  aws_role = { role_arn = "arn:aws:iam::111122223333:role/ExampleAgentRole" }
}
```